**Preflight Checklist: Is This VM Ready for an MCP Tunnel?**

Run through these items before installing the MCP tunnel stack for Claude Platform with Docker Compose.

1. **Access.** MCP tunnels on Claude Platform are in research preview, and trying them starts with a request at https://claude.com/form/mcp-tunnels. Claude Enterprise has a separate MCP tunnels offering, which this checklist does not cover.
2. **Software.** Docker and Docker Compose must both be installed. Add `openssl` 1.1.1 or later if you will provision the tunnel manually.
3. **Egress.** The host has to reach `api.anthropic.com` on 443 TCP and the tunnel edge on port 7844, over both TCP and UDP.
4. **Upstreams.** At least one MCP server must be running and reachable from the host at the address you will list under `routes` in the proxy configuration.
5. **Identity.** Check whether the host has an OIDC identity provider, for example a cloud VM metadata server or SPIFFE. With one, you can take the recommended path, programmatic access, in which the stack's setup component uses Workload Identity Federation to fetch the tunnel token, generate a CA and server certificate, and register that CA with Anthropic. Without one, plan for the manual flow.
6. **Directory.** For the programmatic install, create the working folders and hand `data/` to the account that the containers use:

```bash
mkdir -p mcp-tunnel/{config,data}
cd mcp-tunnel
sudo chown 65532:65532 data
```

The tunnel containers run as UID `65532`, a non-root user, and need write access to `data/`. Running this step takes `sudo` rights on the VM, so confirm that the person doing the install has them.